A developer at a language school is building a Windows app for live group lessons and wants to save the sound of each session to disk, uncompressed, so teachers can replay it. She would rather start from working code than from a blank file.

Anthropic's knowledge-work-plugins repository on GitHub has a starting point. Its Zoom plugin, in `partner-built/zoom-plugin`, is a Claude plugin for planning, building and debugging Zoom integrations. The plugin's video-sdk skill includes a Windows example titled "Raw Audio Capture", at `skills/video-sdk/windows/examples/raw-audio-capture.md`. It contains C++ code for capturing raw PCM audio, meaning uncompressed audio, from Zoom Video SDK sessions.

The example also points to an official sample: `VSDK_getRawAudio`, in the zoom/videosdk-windows-rawdata-sample repository on GitHub. She can read the plugin's code and then compare it with that sample.